Noor's Claude Code mod asks a model a question, reads a saved value, and watches tool calls. She has put off testing it because she assumes every run would call a real model and execute real tools.

Under `claude plugin test`, no model, store, or tool runs. Wherever the mod expects Claude Code to answer, the test supplies the answer with a stub, which is a hook that answers in Claude Code's place. Each test function receives two arguments for this: `$`, which acts as Claude Code and fires events, and `on`, which registers stubs.

```typescript
import { test } from 'claude-code/testing'

test('a tool call is answered by a stub', async ($, on) => {
  on('tool.call', () => ({ result: 'ok' }))
  await $.tool.call({ tool: 'Bash', command: 'ls' })
})
```

Noor registers every stub before the test's first call on `$`, because calling `on` after that throws an error.